**Q: How do I install Anthropic's plugin for product managers?**

Installing the Product Management plugin takes two commands, run in this order:

```
claude plugin marketplace add anthropics/knowledge-work-plugins
claude plugin install product-management@knowledge-work-plugins
```

The first command adds Anthropic's knowledge-work-plugins GitHub repository as a plugin marketplace. The second installs the plugin itself, identified as `product-management@knowledge-work-plugins`: the plugin's name comes before the `@` sign and the marketplace's name follows it. The plugin is primarily designed for Cowork, Anthropic's agentic desktop application, and it also works in Claude Code.